**Q: As in-house counsel, I want to know who makes the privilege call when the litigation-legal /chronology skill flags entries. Can I treat its flags as determinations?**

Counsel makes the call, and the flags are not determinations. The /chronology skill in the litigation-legal plugin (Anthropic's anthropics/claude-for-legal repository) does not decide privilege status for the user. Its Step 0 gate forces the user to choose a privilege posture, which the working chronology's header records as A-cleared, B-mixed or C-aborted. The per-entry `priv` flag then captures a first-pass classification only. Actual privilege determinations are left to counsel per the `[SME VERIFY]` flags, the markers showing that counsel's judgment is needed.